A site reliability engineer at an online grocer notices that the company's OAuth server gets one token request for every API call Claude makes from Slack. The server issues tokens that last two minutes.

The short lifetime is the cause. With a Claude Tag authorization server connection, Claude caches an access token only when `expires_in` is between 5 minutes and 1 day, inclusive. A value outside that range, or no `expires_in` at all, makes Claude exchange a new token on every request to the APIs. A week-long token would cause the same traffic.

Within the range, Claude reuses the token until about 5 minutes before it expires. For tokens shorter than 10 minutes, it reuses them until half their lifetime has passed. With `expires_in` set to `3600`, Claude reuses a token for about 55 minutes; with `360`, for 3 minutes.